Building software with context from a team's own issues, projects, documents, and connected tools is what Claude in Linear Agent allows, according to the Claude Marketplace listing for Linear. The product behind it, Linear, is described in that listing as a system where engineering, product, and design teams plan and build software together.